# Design note: a streaming answer pane with citations in Ruby

**Goal.** Show Claude's answer as it streams through the Anthropic Ruby SDK, list its citations beside the text, and cope with responses that stop mid-block. The app calls `client.beta.messages.stream` with `resumption` enabled and the `resumption-2026-10-08` beta.

**Citations panel.** The SDK's `CitationEvent` offers `event.citation`, a single `Citation`, and `event.snapshot`, an `Array[Citation]` of all citations accumulated so far. The panel redraws from the snapshot, so it needs no list of its own.

**Final record.** `Anthropic::Streaming::MessageStopEvent` is yielded when a full `Message` object has been accumulated. The handler stores `event.message` at that point.

**Interrupted blocks.** With this beta and `resumption` enabled, a response can end partway through a block. Three signals identify the case:

- The `ContentBlockStopEvent` for that block reports `event.incomplete` as `true`.
- Its `event.content_block` is an `incomplete_*` block, for example `incomplete_tool_use`.
- `stream.accumulated_message` lists the block under `incomplete_content` and leaves it out of `content`.

The pane marks such an answer as unfinished and offers to resume the turn.

**Resumed turns.** A resumed response repeats the output of the block that was cut off, and the events for that repeated output have `replayed` set to `true`. Two approaches were considered. Reading through `stream.text` avoids duplicate text because it skips replayed events, but it yields text deltas only and so provides no citations. Iterating with `stream.each` exposes the events themselves. The pane needs citations, so it uses `stream.each` and does not append text from events whose `replayed` is `true`.